Product builders who want to see how AI agents are evaluated, illustrated with real examples from startups that build on Claude, can watch a session by Anthropic's Applied AI team. It is hosted on claude.com and offered on demand. The webinar's title is "Evals for AI Agents: How Product Builders Get the Most Out of Every New Model", where "evals" is short for evaluations.